**Q: `PR Steward can't read this repository's settings for bots`. What are the rules for that config?**

Claude Code's PR Steward reads its settings for GitHub bots from the `steward:` block in `.claude/skills/steward/SKILL.md`, and this comment means the block needs fixing. Begin with whatever the comment itself tells you to correct. Then check the block against these rules:

- Each bot is written in the form `bot:renovate`.
- The `bot_authors` list has at most 20 bots.
- `bot:claude` is left out of `bot_authors`.
- The block has no key other than `bot_authors`, `max_usd_per_pr`, and `allow_auto_merge`.

If PR Steward is silent on one bot's pull request, its comment about the block may be on another pull request from a bot.